**Q: If Claude's reply has an opening `<code>` tag but no closing one, the Cookbook's `extract_code_and_response` helper just grabs everything after the opening tag, right?**

No. That Python function, from the Claude Cookbook recipe "Using Haiku as a sub-agent" (March 13, 2024), splits a Claude response into code and prose, and it returns code only when it finds both `<code>` and `</code>`:

```python
start_index = response.find(start_tag)   # start_tag = "<code>"
end_index = response.find(end_tag)       # end_tag = "</code>"
if start_index != -1 and end_index != -1:
    code = response[start_index + len(start_tag) : end_index].strip()
    non_code_response = response[:start_index].strip()
    return code, non_code_response
else:
    return None, response.strip()
```

With either tag missing, the `else` branch runs. The code value is `None`, and the entire response, stripped of leading and trailing whitespace, comes back as the non-code text. Any partial code stays inside that text.